**Bash deny rules and the PowerShell tool**

A Bash deny rule, placed in a Claude Code settings file or passed with `--disallowedTools`, also turns off the preview PowerShell tool for the session on Windows with Git Bash installed. PowerShell has its own permission rules and isn't restricted by `Bash` rules, so leaving it on could let Claude run the denied command. A scoped rule like `Bash(git push *)` turns off only PowerShell, with no warning. A bare `Bash` rule removes both shell tools. Setting `CLAUDE_CODE_USE_POWERSHELL_TOOL=1` or adding a scoped `PowerShell` rule keeps PowerShell on.